**Model-graded pointwise rubric: when to choose it**

The model-graded pointwise rubric grades one output at a time. A second Claude call receives the case input, a single output from the app and a rubric of criteria, and it replies with a score plus a short explanation. It suits open-ended outputs, including summaries, explanations and drafted emails, where no single answer is correct but the quality criteria are clear. Either of two conditions points to it: no baseline exists for comparison, or the team wants an absolute number per case rather than a win rate.